`ZOOM_SDK_KEY` and `ZOOM_SDK_SECRET` are variable names used in some older samples, according to the Video SDK environment variable reference of the Zoom plugin for Claude in Anthropic's knowledge-work-plugins repository. The reference says to prefer the explicit `ZOOM_VIDEO_SDK_*` names. Its table of standard keys has two of that form: `ZOOM_VIDEO_SDK_KEY` and `ZOOM_VIDEO_SDK_SECRET`.